The `supplier-quote-request` skill in Claude for Manufacturing looks up a part or process in the plant's Approved suppliers table by finding the commodity it belongs to. Its instructions tell Claude to state which row it matched and the reason, as in the skill's example: "black oxide, matched on the drawing note 'black oxide per MIL-DTL-13924'". If two rows could both match, Claude is told to ask the buyer which one applies and not to pick one itself.